**Q: My assumption is that I can vet an AI provider much the way I vet any SaaS vendor. Is that fair, and how does Claude Code stack up?**

That matches Anthropic's advice. Its enterprise guide to securing coding agents (November 23, 2026) says to hold AI providers to a checklist similar to your SaaS one, which covers controls such as single sign-on, role-based access, data handling terms, and audit logs.

For Claude Code, the guide lists single sign-on and role-based access control (Enterprise), managed the way you manage other enterprise tools, along with a SOC 2 Type 2 report and ISO 27001 certificate in the Anthropic Trust Center. Anthropic also states that it doesn't train generative models on code or prompts under its commercial terms, unless your organization has chosen to share that data.